**TypeScript: which `await` throws on unparseable tool input?**

*I put try/catch around `await stream.finalMessage()`, yet a JSON error from an `eager_input_streaming` tool escaped from my event loop.*

The TypeScript Claude SDK materializes a tool's input at `content_block_stop`, the event that closes the block. If the eagerly streamed (unbuffered, unvalidated) JSON can't be parsed at all, the error rejects whatever you are awaiting at that moment. When you iterate events, that is the `for await (const event of stream)` loop; otherwise it is `await stream.finalMessage()`. Cover both with one handler:

```typescript
try {
  for await (const event of stream) {
    // handle events
  }
  const message = await stream.finalMessage();
} catch (err) {
  // handle only the JSON parse error; rethrow typed API errors
}
```

Inside the catch, rethrow errors such as `RateLimitError`, and cap your retries.